**Q: Could a single file-hungry agent take down our database? We run self-hosted Claude Managed Agents on Docker Compose, and I figured that session storage was capped.**

There is no cap. On Docker Compose, session volumes (the `/workspace` volume that each session has) have no size limit, and they share the database's disk. They can fill that disk and stop the database.

Watch the disk and free space when it runs low. This command shows the size of each volume:

```bash
docker system df -v
```

When you free space, never run `docker volume prune --all` on the Docker host. That command deletes the files of live sessions that are between turns.